The MCP Server Card format is meant to remain as near as possible to a subset of `server.json`. For that reason, the charter of the Model Context Protocol's Server Card Working Group names the Registry Working Group as a related group and requires coordination between the two, so that the Server Card format and `server.json` do not diverge.